A university's IT developer runs a transcription helper in long Zoom faculty sessions. Late in one session it lost its connection, and when it tried to come back it was refused with "invalid token".

The Zoom plugin's Meeting SDK Bot (Linux) guide ties this symptom to the OBF token, which lets the bot join "on behalf of" a user, expiring during the meeting. The guide's first fix is to fetch a fresh OBF token in `attemptRejoin()`, the function that rejoins after a disconnection, before rejoining. Its sample marks the place:

```cpp
if (isOBFTokenExpired()) {
    cout << "[RECONNECT] OBF token expired, fetching new one..." << endl;
    // TODO: Call REST API to get fresh OBF token
}
```

It also says to monitor expiration through `expire_in` from the API response and to request longer-lived tokens. The maximum TTL (token lifetime) is 7200 seconds, or 2 hours.